**Q: What if the owner flat-out asks which CRM to get?**

The smb-onboard skill in Anthropic's Small Business plugin handles that case separately. Ordinarily it has Claude ask what an owner uses without naming a vendor, but it treats the question "which CRM should I get?" as an explicit invitation to discuss the options. The skill then has Claude describe what each connector in the CRM category unlocks. Its gotchas file sets two conditions on those descriptions: the connectors are presented alphabetically, and each is described in the same number of words. After laying out the options this way, Claude is to let the owner choose.